**The agent toolset**

The agent toolset is Anthropic's bundled set of file, bash and web tools for managed agents, the Claude Platform feature that runs an agent loop on Anthropic's infrastructure. For tasks that these tools cover, such as creating a file and counting its lines, you don't have to define any tools yourself. Enable it by placing this entry in the agent's `tools` array, shown here in Python:

```python
tools=[
    {"type": "agent_toolset_20260401", "default_config": {"enabled": True}}
]
```